**Removing a tool from sessions that already exist**

Imagine pausing a misbehaving agent on a self-hosted Claude Managed Agents server and removing one of its tools. Sessions created earlier would still hold that tool after the unpause, because they retain their starting set. To close the gap, either archive those sessions or apply a tools update to every one of them during the period when the agent reports `paused`.